Someone who never joined a public Slack channel can still find a notification in their Activity view after Claude mentions them there. A person outside a private channel gets nothing from the same kind of mention, and the message stays hidden from them until they are invited. The difference comes from Slack itself, which handles a mention posted by Claude through Claude Tag just as it handles any message posted by an app.